**Only 20 users came back when I listed our org's members, and we have several hundred. Is 20 a hard cap?**

No, 20 is only the default page size. On the Claude API's beta List Users endpoint, `GET /v1/organizations/users`, the `limit` query parameter sets how many users are returned per page. It defaults to 20 and accepts any value from 1 to 1000.

```bash
curl "https://api.anthropic.com/v1/organizations/users?limit=1000" \
    -H 'anthropic-version: 2026-10-21' \
    -H "Authorization: Bearer $ANTHROPIC_API_KEY"
```

A request with `limit=1000` fits several hundred members on a single page. An organization with more than 1000 members still needs pagination, because 1000 is the maximum. Check `has_more` in the response, and pass `last_id` as `after_id` to get the next page.